**Our system prompt is huge, and Claude Opus 4.8 now thinks before far more replies than we'd like. Can we dial that back without switching thinking off?**

Yes. Adaptive thinking, which you enable on Claude Opus 4.8 with `thinking: {type: "adaptive"}`, can be steered through the prompt. Large or complex system prompts can make the model think more often than you want. Guidance such as this tells it when thinking is worthwhile:

```text
Thinking adds latency and should only be used when it will meaningfully improve answer quality — typically for problems that require multistep reasoning. When in doubt, respond directly.
```

After adding it, measure the effect on performance, as you would with any prompt change.